The Programs page in the Claude Console shows whether your Claude Platform organization has Enterprise Frontier Safeguards (EFS, beta): it appears there with a **Configure** button. For a Google Cloud Storage bucket, make a second check on the Data retention page, with **Organization** selected at the top, that **Connect storage** lets you select **Google Cloud Storage**. When it doesn't, contact your Anthropic account team before part 1 of setup, which is checking your Google Cloud organization policies.